A developer streaming Claude responses with an Anthropic SDK may see the stream end early, with an error reaching the code that reads it. Watching the incoming events for one named `error` would not catch this case, because the SDK never passes that event along. What happened underneath is that the Claude API sent an `event: error` server-sent event, for instance an `overloaded_error` during high usage, and the SDK closed the stream and surfaced an error to the reader.